# How to list a vault's credentials with the Anthropic Terraform provider

The Anthropic Terraform provider manages an Anthropic organization and its Claude Managed Agents resources as code. It is in public beta, so breaking changes may require updates to a configuration. Its `anthropic_beta_vault_credentials` data source lists the credentials that belong to one vault.

**Step 1: declare the provider.** Use `anthropics/anthropic`, the only official source address, and run `terraform init` to install it from the Terraform Registry.

**Step 2: name the vault.** The String argument `vault_id` identifies the vault whose credentials are listed. No other argument is required.

**Step 3: add optional arguments as needed.**

- `include_archived` is a Boolean that decides whether archived credentials are part of the results. Its default is `false`.
- `max_items` is a Number that caps how many items are fetched. Leaving it unset or setting it to 0 fetches all of them.
- `betas` is a List of String holding extra values for the `anthropic-beta` header. The value `managed-agents-2026-04-01` is always sent, and the provider's own `betas` are sent too, so this list only adds to them.

```hcl
terraform {
  required_providers {
    anthropic = {
      source = "anthropics/anthropic"
    }
  }
}

variable "vault_id" {
  type = string
}

data "anthropic_beta_vault_credentials" "example" {
  vault_id         = var.vault_id
  include_archived = true
  max_items        = 50
}
```

This configuration fetches at most 50 credentials from the vault and includes archived ones. It sets no `betas`, and the data source still sends `managed-agents-2026-04-01` in the `anthropic-beta` header.